The person who filed a travel agency's application with Anthropic has handed the project to a backend developer. The agency builds an itinerary generator on the Claude API. The developer knows that approval came through but has no idea where to click next or what will be asked.

For Enterprise Frontier Safeguards (EFS, in beta) on Claude Platform, setup is finished in the Verification Portal, Anthropic's site for applying to programs:

1. Go to https://portal.anthropic.com.
2. Under **Programs**, open **Enterprise Frontier Safeguards**.
3. Click the setup button that appears, such as **Finish setup**.
4. Follow the prompts.

The prompts ask how each organization is used, internal use or customer use, and whether it processes PHI (protected health information). The developer should have those answers ready, because selecting **Customer use** can't be undone by the agency itself. When the terms appear, the developer accepts them or finishes without them, as the agency decided.